Billing for thinking in a Claude API tool loop includes an input component. A tool loop is one assistant turn made of several requests, and the thinking blocks that carry Claude's reasoning from earlier requests remain in the context on every model. On the later requests of that turn, they are charged as input tokens. If Claude reasons before calling `get_weather`, the follow-up request with the tool result counts that reasoning as input. Trimming is no safe workaround: editing, reordering or dropping some blocks of a run returns a 400 error.